**Seeing a session saved to Redis and resumed**

To watch the TypeScript Claude Agent SDK run a `query()` and resume it with Redis as the transcript store, you need a running Redis server, `SESSION_STORE_REDIS_URL` and `ANTHROPIC_API_KEY`. Install dependencies in `examples/session-stores/redis` with npm or bun, start a container, and call the `demo` script:

```bash
npm install
docker run -d -p 6379:6379 redis:7-alpine
SESSION_STORE_REDIS_URL=redis://localhost:6379/0 npm run demo
```

Swapping `demo` for `test:live` checks live conformance against that server, while plain `npm test` uses a mock and works with no Redis at all. The S3 and Postgres `SessionStore` examples are run the same way.